**Prefix or exact matching for Claude Code's model allowlist**

Whether the entry `"claude-opus-5"` in Claude Code's `availableModels` allowlist admits `claude-opus-5-5` depends on a matching mode. Under `"prefix"` it does, because IDs that add a segment to a listed ID count, and this mode applies when nothing is set. Under `"exact"` it doesn't, and just Opus 5 passes. The mode is the value of `availableModelsMatch`:

```json
{
  "availableModelsMatch": "exact"
}
```

Only managed settings can carry it, on v2.1.283 or newer. Placed in a user, project or local file, or passed through `--settings`, it produces a warning and is ignored.